Field engineers at a construction firm keep their site notes in OneNote and want Claude to read them. Henrik, who manages the laptops, is ready to add the permission today, although some machines on remote sites haven't updated Claude Desktop in a while.

He should wait for those machines. In the local Microsoft 365 connector, `User.Read.All` and the four OneNote scopes (`Notes.Read`, `Notes.Read.All`, `Notes.ReadWrite`, and `Notes.ReadWrite.All`) require Claude Desktop 19.9903.0 or later. An earlier version rejects the connector's whole `managedMcpServers` entry when its `scope` field lists one of them. Henrik confirms that every device has updated before adding the scope. These scopes also need admin consent in Microsoft Entra before they are listed, since Entra otherwise refuses the whole token request with `AADSTS65001`.